**`destination_confirmed` is false on an export event, so the transfer failed and nothing left Claude, right?**

That reading is wrong. In the Compliance API activity feed (`GET /v1/compliance/activities`), `destination_confirmed` on a `claude_file_exported` activity reports whether the destination confirmed receiving the whole file. False means only that this confirmation didn't come. Some or all of the file was sent, and the destination may have kept what it got. Treat the event as data that left Claude, and don't discard it as a failed attempt. The field is set when `export_destination` is "connector", meaning that the file went to an MCP server, and `mcp_server_id` on the same activity tells you which one.